**Reaching the Anthropic-operated Claude API through a Google Cloud project**

A team that wants inference served by the Claude API that Anthropic runs, with access going through its own Google Cloud project, uses the service named Claude Models on Google Cloud (Anthropic managed). In a Claude apps gateway, the matching setting is `provider: anthropicGoogleCloud` on an entry under `upstreams` in `gateway.yaml`, available once the replicas run Claude Code v2.1.307 or later. This is a different provider from `vertex`, which sends requests to Google Cloud's Agent Platform.